**Matching a bucket file to the Safety Cases API**

*Do I need a lookup table between case files in our bucket and IDs in the Safety Cases API? Also, one file has `workspace_id: null`. Corrupt?*

No lookup table is needed. In Enterprise Frontier Safeguards (beta on Claude Platform), each Safety Case has one `id`, starting with `rvc_`, such as `rvc_01Hq3Zt8KpWv5NcR2yLbXs7D`. That ID names the Safety Case file, names your response file, and is the ID that the Safety Cases API uses.

The null is valid too. `workspace_id` identifies the workspace that sent the messages and starts with `wrkspc_`, but it's `null` when the messages name no workspace. Your code should accept both forms.